**Most REST APIs I've used ignore extra query parameters. I tacked a tracking parameter onto my plugin list URL and it broke. Expected?**

Yes. The Claude Enterprise Plugins API does not ignore a query parameter that the endpoint doesn't recognize; it rejects the request with `400`. Remove the extra parameter, and check the others for typos, since a misspelled name is also unrecognized.

Keep in mind that `400` has other meanings here. The same status covers invalid input and an operation that does not apply to the plugin or marketplace you named. If the error persists after you trim the query string, look at those causes next.